A configuration-as-code tool for a bank's platform team reapplies the desired access baseline to each Claude Enterprise plugin collection on every run, and it has an "undo" step that tries to blank the value out.

The value is a marketplace's `default_installation_preference`, written through the Plugins API (Claude Enterprise only) with `POST /v1/organizations/plugin_marketplaces/{marketplace_id}` and `write:plugins`. Reapplying is harmless: writing the value already set changes nothing. The undo step cannot work, though. The field cannot return to `null`; once a marketplace has a default it keeps one, as in claude.ai. The tool can write a different value instead.

First runs have one quirk. A marketplace whose default was never set reports `not_available` while holding no actual setting. Its first write therefore counts as a change, even when the value written is `not_available`.